Graduate student Bao wants his own GitHub App for running Claude on a thesis repository, but he would rather read the configuration and paste it in himself than open a downloaded HTML helper page.

Claude Code Action offers an alternative to its Quick Setup Tool (`create-app.html`): using the manifest file directly. The action's repository contains `github-app-manifest.json`, the pre-configured manifest for a custom GitHub App.

Because his repository sits under a personal account, Bao visits https://github.com/settings/apps/new. For an organization, the place to go is that organization's app settings. There he looks for the "Create from manifest" option and pastes in the JSON content of `github-app-manifest.json`.

The creation flow then continues as it does with the tool. GitHub shows a preview of the app configuration, Bao confirms the app name, and he clicks "Create GitHub App".